# How the Anthropic Java SDK retries failed requests

The Anthropic Java SDK, the Java client for the Claude API, repeats some failed calls without any code from the application. Out of the box it makes up to two retries, so one method call can produce three attempts in all.

Only certain failures qualify for another attempt:

- connection errors and timeouts
- 408 Request Timeout
- 409 Conflict
- 429 Too Many Requests
- 5xx server errors

The HTTP status is not always the deciding signal. A response can carry an `x-should-retry` header whose value is `true` or `false`, and when that header is present the SDK obeys it in place of the status code. A 5xx response marked `x-should-retry: false` is therefore not repeated, even though its status appears in the list above.

Once the SDK has decided to try again, it has to choose how long to pause. It waits for the period given in the `retry-after` header, or it uses a short exponential backoff, a delay that grows from one attempt to the next.

The retry count is a client setting. Calling `maxRetries` on the client builder replaces the default of two:

```java
import com.anthropic.client.AnthropicClient;
import com.anthropic.client.okhttp.AnthropicOkHttpClient;

AnthropicClient client = AnthropicOkHttpClient.builder()
    .fromEnv()
    .maxRetries(4)
    .build();
```

This client retries an eligible failure up to four times after the first attempt.